# How the kind of Slack channel affects Claude Tag setup

Claude Tag manages per-channel access through channel pages on the **Channels** tab at `claude.ai/admin-settings/claude-tag`. An admin adds bundles, which grant Claude access such as connectors, to a page. Whether a channel is public or private decides how the page comes to exist, and whether it is shared decides which bundles take effect.

**Public channels** can be configured ahead of time. A channel that Claude isn't in has no page yet, but entering at least two characters of its name in the tab's search field lists it under **Channels Claude isn't in**. Selecting **Add Claude here** creates the page, and bundles can be added from that point. Despite its label, the button doesn't put Claude in the channel. The page's settings wait until someone adds Claude in Slack.

**Private channels** follow the opposite order. They aren't offered under **Channels Claude isn't in**, which lists public channels only. Claude must first be added to the channel in Slack, after which the page appears on the **Channels** tab.

**Channels shared across workspaces in an Enterprise Grid** don't use bundles attached to the channel, and they don't use bundles attached to its workspace either.

**Channels shared with another company through Slack Connect** behave differently. After Claude is turned on in the channel, the bundles attached directly to it apply, even those that were attached while the channel was still internal. The connectors in those bundles are available to Claude when it works for the other company's members in the channel too.

| Sharing | Bundles attached to the channel |
| :- | :- |
| Across workspaces in your Enterprise Grid | Don't apply |
| Slack Connect, once Claude is turned on | Apply |